# Code review: porting a structured outputs call from TypeScript to C#

**Context.** This change moves a contact extractor to the Claude C# SDK. It uses structured outputs, the Claude API feature that makes the response follow a JSON schema sent with the request. The old TypeScript version handed a plain JSON schema to `client.messages.parse()` through `jsonSchemaOutputFormat()`, a helper that needs no Zod install, and read `response.parsed_output`.

```csharp
var client = new AnthropicClient();

var response = await client.Messages.Create(new MessageCreateParams
{
    Model = Model.ClaudeOpus5_6,
    MaxTokens = 1024,
    Messages = [
        new UserMessageParam
        {
            Content = "Extract the contact: John Smith (john@example.com)"
        }
    ],
    OutputConfig = new OutputConfig
    {
        Format = new JsonOutputFormat
        {
            Schema = new Dictionary<string, JsonElement>
            {
                ["type"] = JsonSerializer.SerializeToElement("object"),
                ["properties"] = JsonSerializer.SerializeToElement(new
                {
                    name = new { type = "string" },
                    email = new { type = "string" },
                }),
                ["required"] = JsonSerializer.SerializeToElement(
                    new[] { "name", "email" }),
            },
        },
    },
});

Console.WriteLine(response);
```

**Approved: the request shape.** The nesting is right: `MessageCreateParams.OutputConfig` holds an `OutputConfig`, its `Format` is a `JsonOutputFormat`, and its `Schema` is a `Dictionary<string, JsonElement>`. Building every value with `JsonSerializer.SerializeToElement(...)` is also correct.

**Change requested: a missing key.** Every object in a raw schema must set `additionalProperties` to `false`. Add it like the other keys:

```csharp
["additionalProperties"] = JsonSerializer.SerializeToElement(false),
```

**Change requested: reading the result.** The last line prints the response object instead of the extracted contact. The JSON sits in a text content block. Project each block to its `Value`, filter to `TextBlock`, take the first, and deserialize its `Text` into a `JsonElement`:

```csharp
if (response.Content.Select(block => block.Value).OfType<TextBlock>().FirstOrDefault() is { } textBlock)
{
    var contact = JsonSerializer.Deserialize<JsonElement>(textBlock.Text);
    Console.WriteLine(contact);
}
```

The file needs `using System.Text.Json;`, `using Anthropic;` and `using Anthropic.Models.Messages;` at the top.